An online shop generates product descriptions for forty items, every call sharing one long brand style guide. The developer noticed that launching everything together reuses nothing, and now waits for the first description to finish completely before starting the rest. That works, but it delays the job more than needed.

With prompt caching on the Claude API, an entry written at a `cache_control` breakpoint is readable as soon as the first response begins streaming. Completion is not required. For a fan-out, meaning N requests over one shared prefix, the sequence is:

1. Send one request.
2. Await its first streamed token, not the full response.
3. Fire the remaining N-1 requests.

For the shop, the other thirty-nine calls go out once the first token arrives, and they read the style guide from the cache that the first call just wrote.